Priya runs a small translation agency and has been pasting each new brief into a chat window to ask how the job should be split, then copying the answer into her Python script by hand. The orchestrator-workers recipe in the Claude Cookbook (published December 19, 2024) automates that planning step. An orchestrator is a central LLM that studies a task and decides which subtasks worker LLMs should handle.

In the recipe's Python class, `FlexibleOrchestrator.process(task, context)` begins by filling a prompt template and making a single planning call:

```python
orchestrator_input = self._format_prompt(self.orchestrator_prompt, task=task, **context)
orchestrator_response = llm_call(orchestrator_input, model=self.model)
```

Her brief goes in as `task`, and any entries in the `context` dictionary become additional template variables. The `llm_call` helper from `util.py` sends the prompt to Claude and returns the text response; the default model is `claude-sonnet-5-5`. A template placeholder with no matching variable raises a `ValueError`.